Terraform state for organization resources managed with the Anthropic Terraform provider (in beta) contains no secrets. It does reveal which people and which service accounts can act in your organization. State here means Terraform's plain-text record, which for these resources covers items such as the workspace and service account layout and the federation issuers and rules.